**How to resume custom tool work after reconnecting to a paused Managed Agents session**

Suppose your client lost its connection while a Claude Managed Agents session was paused on custom tool calls, which are the calls that your application executes and answers. These steps bring it back without repeating an approval or running a stale call.

1. **Find what is pending.** Locate the latest `session.status_idle` event and read `stop_reason.event_ids`. That list names the calls to answer. If the session uses async tools, don't treat the list as complete, because the latest idle event might leave out a call that is waiting.

2. **Drop the calls that are already closed.** Two signs mark them: the call's thread has terminated, or the call shows a result that your client did not send. Skip those calls.

3. **Look for your own earlier approvals.** Approval does not change the `evaluated_permission` field on the `agent.custom_tool_use` event, so an approved call still reads `ask`. Search the session's events for the `user.tool_confirmation` you sent. When you use `events.list()` for this, a confirmation counts only if it carries a `processed_at`.

4. **Answer approved calls with the result alone.** Where your confirmation is present, send just the `user.custom_tool_result`.

5. **Handle the rest as you would live.** For `allow`, run the tool and send its result. For an `ask` that has no confirmation yet, send a `user.tool_confirmation` and run the tool only if you approved it. A denied call gets neither execution nor a result.